**`user.tool_confirmation` field reference**

`user.tool_confirmation` answers a paused tool call in Claude Managed Agents (beta) and has these fields:

- `type`: the string `user.tool_confirmation`.
- `tool_use_id`: the ID of the tool-use event, such as `sevt_011CZkZbMpR8aS3Wtv5Yq2Ln`.
- `result`: `"allow"` or `"deny"`, spelled `Result` in C# and Go.
- `deny_message`: text that explains a denial.

Confirmations for several calls fit in a single `events` request, with one such event per call whose `evaluated_permission` is `"ask"`.